A deployment job at an online wine merchant pushes the same set of secrets into every environment, including a sandbox where nobody has configured alert emails. The developer worries that a lone mail password there counts as a half-finished setup.

A self-hosted Claude Managed Agents server has a startup rule for incomplete email settings: set a `mail` value, and `mail.host`, `mail.from` and `mail.recipients` must all be present. `CMA_MAIL__PASSWORD`, the environment variable for `mail.password`, is the single value that doesn't set off this rule. Adding `mail.port` or `mail.username` to the sandbox would.

A separate rule still applies to the password. It pairs with `mail.username`, and the two are set together or not at all. With just one, the server can't send email, and the risk detection settings define cases where it also doesn't start. Leaving the password out of the sandbox satisfies both rules.